**How-To: Building a Resale Practice in the Claude Partner Network**

Anthropic built the Claude Partner Network to help any partner build a Claude practice and to help customers find qualified partners. Its reseller program, launched in Japan and Korea, lets partners sell Claude to their own customers. A partner in the program can put its elements to use as follows.

1. **Certify employees.** Staff can build expertise with Claude and earn certification through Anthropic Partner Academy. Anthropic says certification gives customers confidence in a partner's ability to make Claude work for them.
2. **Prepare to support customers.** The partner provides technical support to its customers, and Anthropic backs that support.
3. **Choose an architecture.** Partners can resell Claude on Amazon Bedrock and can build with the architecture that works best for them.
4. **Check for cloud commitments.** A partner can allow its customers to use their committed cloud spend.
5. **Know what Anthropic funds.** Anthropic has committed $100 million to support three things: partner training, dedicated technical support and shared marketing.

Anthropic cited one project as an example of the Claude deployments that partners in these countries have delivered. It said that one of the program's launch partners rebuilt a project management system for a construction company. The system was 20 years old, and the rebuild took seven months.